**Runner exits with `cannot create or write to base directory`**

*Switched the container to a non-root user. Runner now dies at startup with this error. Fix?*

The runner's user can't write to the base directory. A Claude Code self-hosted runner (self-hosted environments are in public beta on Team and Enterprise plans) checks this at startup, before it registers: it creates the directory, confirms it can write there, and exits with that message if it can't. The base directory normally defaults to `/workspace`, and a runner started as root creates that default itself, which is why your earlier setup worked. For a non-root runner you have two options. Create the directory and give the runner's user ownership before starting the runner, or point `--base-dir` at a directory that user already owns.